**Q: Cache hits on my Claude agent drop now and then when a delayed tool result arrives, but only sometimes. What should I look for?**

Check what came just before the late result, meaning the async tool result delivered later in the conversation. In the Claude Messages API a late result goes at the end of `messages` and usually leaves cached content alone, but these situations differ:

* **The preceding response was empty, or you left it out.** The late result can invalidate the prompt cache from the previous result on.
* **The preceding response ends at a `compaction` block.** A late result sent right after it can invalidate the cache starting at that call's latest result before the block.

In both cases invalidation is possible, not certain.